**Starting Claude Code on Linux when `/home` is an autofs map**

Start-up on Linux was improved in Claude Code 2.1.323 for systems whose `/home` is an autofs map: the tool stopped looking up files directly in `/home`. That directory sits one folder below `/`. For a map root located further down than that, the user should set `CLAUDE_CODE_AUTOMOUNT_ROOTS`.